An updated application to Anthropic's AI for Science Program is the way to revisit a credit allocation. It is meant for a research program whose needs change significantly over time after its free API credits have been allocated. Submitting it opens a discussion with Anthropic about potential adjustments to the allocation, and an adjustment is a possibility rather than an automatic result.